**Reading the reset in `spend limit reached`**

Claude Code's `spend limit reached` message comes from a Claude apps gateway whose operator has capped your spending, and its ending tells you how long to wait:

* A reset time, such as `resets Nov 30, 4pm (America/Los_Angeles)`: wait until that time.
* Only a date, such as `resets Dec 1`: wait until 00:00 UTC on that date.
* Neither a time nor a date: your cap is $0, or the gateway runs a version earlier than v2.1.225.